**The renewal-tracker handoff in saas-msa-review**

The saas-msa-review skill belongs to the commercial-legal plugin in Anthropic's claude-for-legal GitHub repository and guides review of SaaS subscription agreements. One of its handoffs goes to renewal-tracker, another skill in the same plugin. When Claude finds the renewal date and the notice window in a SaaS agreement, the skill instructs it to pass both to renewal-tracker. The record goes into a register with a defined set of fields, and the complete schema for that register is kept in this file:

```
skills/renewal-tracker/references/renewal-register.yaml
```